**Q: I saw something called "GSC Optimizer" in the Claude marketplace. What is it, and what do you get with it?**

Its full name is GSC (Search Console) Optimizer - Automations.app, and it is a plugin listed in the Claude marketplace on claude.com, where an "Add to Claude" button is offered. GSC stands for Google Search Console. The plugin bundles 12 technical skills, which the listing describes as Google Search Console optimizer skills. Between them they cover eight areas: property mapping, authorized read queries, pagination, data freshness, filters, GA4 alignment, bulk export and report QA. Individual skills address narrower jobs, for example `gsc-api-bounded-pagination` for paging through query results and `gsc-api-freshness-windows` for designing date windows.